**Q: I invited a colleague from a sister organization under our parent org to a Claude artifact. She counts as internal, so removing her later takes everything back, correct?**

Neither part holds. With these invitations (beta on Enterprise plans), a colleague from another organization under the same parent organization otherwise counts as someone invited from outside your organization, and she counts toward the limit of 50 people per artifact. She can also duplicate most artifacts into her own organization at any access level, including Viewer. Removing her access to your artifact doesn't remove that copy, so consider this before you send the invitation.